A programming instructor wants Claude Code to stop starting the Explore subagent during her classroom demonstrations. She is deciding between writing the restriction into a file and typing it when she starts Claude Code.

Both places work for an `Agent` deny rule, the permission rule that stops Claude from starting a subagent with the Agent tool. In settings, the rule goes in the `deny` array. This example denies the Explore subagent:

```json
{
  "permissions": {
    "deny": ["Agent(Explore)"]
  }
}
```

On the command line, she passes the same rule with the `--disallowedTools` CLI flag:

```bash
claude --disallowedTools "Agent(Explore)"
```

The name in parentheses selects one subagent, so `Agent(Explore)` leaves other subagents, such as Plan, unmatched by this rule.